**A vim habit wipes a task description**

Years of vim have trained Marek to tap `Esc` whenever he pauses typing. While describing a refactoring job on the Claude Code screen that lists his background sessions, he did exactly that and lost three sentences. Afterward he drafted such tasks in a separate file and pasted them in.

The screen is agent view, opened with `claude agents` and in research preview, so its shortcuts may change. Before v2.1.239, `Esc` cleared its input. Claude Code v2.1.239 changed the key for people who have vim editor mode turned on: pressing `Esc` in agent view's input switched from INSERT to NORMAL mode and kept the typed text, the same way the main Claude Code prompt behaves. The change was tied to vim editor mode being on. With that mode and v2.1.239 or later, Marek can write directly in the input.